`claude-sonnet-5-5` is the model ID of Claude Sonnet 5.5, a legacy model in the Sonnet line that was released on September 28, 2026. Legacy does not mean retired: the model's status is Active (legacy), and it is still available. Its retirement date is not sooner than September 28, 2027. Claude Sonnet 5.6 is now the current Sonnet model, so developers who use Claude Sonnet 5.5 should consider migrating to Claude Sonnet 5.6.